**Built-in `gh api` on the self-hosted runner**

The built-in `gh api` is a command that Claude Code 2.1.287 (October 1, 2026) added to the self-hosted runner. It is REST only. It was provided for sessions that use Anthropic-managed git and run on macOS or Linux machines where the GitHub CLI is not installed, so that those sessions had `gh api` without the CLI.